# How Claude Code reports a failing mod hook

A Claude Code mod adds behavior through a hooks module, whose hooks are functions that run on events such as `tool.call`. A failing hook doesn't end the session. Claude Code writes a line about the failure and carries on, and the wording of that line identifies the kind of failure.

**The hook is skipped.** A hook may throw, run past its time limit, or return a result of the wrong shape. The line then gives the mod's name, the event, the words `hook skipped:`, and a reason:

```
first-mod: tool.call hook skipped: threw Error: boom
```

Until the mod reloads, this line shows only once for each event and kind of failure, so one line can stand for many failures. The debug log, which `claude --debug` turns on, records every occurrence.

**A value can't be copied.** Some hooks check an action, and `tool.call` is one of them. When Claude Code fails to copy a value to or from such a hook, it writes `call refused` or `result withheld`. With the first, Claude Code refused the action in the hook's place. With the second, the tool's work stays done, and Claude reads a note where the result would have been. The text that reaches Claude can contain `could not be given to a hook that checks it` or `a hook that checks this result could not hand back its answer`.

**The whole mod is unloaded.** Installed mods all run on one shared worker thread. If that worker crashes or stops responding and Claude Code traces the problem to one mod, the mod is unloaded, as in `first-mod was unloaded: it crashed the hooks worker`. One cause is a hook that blocks the thread, such as a loop that never awaits. The hook has to be fixed.